Two gym chains share one vendor's member-chat product, built on Claude through Google Cloud. The vendor's engineer worries that trouble caused by one chain's traffic would be indistinguishable from the other's, and has been pasting the chain's name into each prompt as a label.

With Enterprise Frontier Safeguards (EFS) on Claude models on Google Cloud (Google managed), in beta and called Preview by Google Cloud, the separation comes from user profiles. The vendor is the platform and each chain is an end customer. Every end customer has its own user profile in the vendor's Anthropic organization, and the vendor sends that profile's ID on every request it makes for that customer. An issue with one chain can then be isolated from the other.

Both chains' requests still travel through the same Google Cloud project, the one that has EFS turned on.